**Q: Biostatistician here. Statistical and design acronyms in the clinical-trial-protocol skill's sample abbreviation list?**

In Anthropic's anthropics/healthcare repository, Step 4 of that skill gives these among its examples for the protocol's Abbreviations subsection. The analysis methods are ANCOVA (Analysis of Covariance) and MMRM (Mixed Model for Repeated Measures). ITT is Intent-to-Treat and PP is Per-Protocol. For estimates and spread, it lists HR (Hazard Ratio), OR (Odds Ratio), CI (Confidence Interval) and SD (Standard Deviation). Design-side entries are RCT (Randomized Controlled Trial), PRO (Patient-Reported Outcome) and SoA (Schedule of Activities). Claude is instructed to treat the list as illustrative and to write a full, protocol-specific version.